**Telling tool failures from missing results in an MCP load test**

A call in an MCP Inspector load test can fail in two ways, and the summary counts them separately. Sometimes the server executes the tool and returns a result flagged `isError: true`; those land in `toolErrors`. Other times nothing comes back, because the request timed out, the connection dropped or a protocol error occurred; those land in `errors`. When you want one figure for overall failure, the summary supplies the share of all `requests` that failed either way, rounded to four decimal places, as `errorRate`.